**Testing a `REVIEW.md` rule with `/eval-builder`**

`/eval-builder` lets you try a code review rule before it is merged. The rule goes into the `REVIEW.md` file at the root of your repository, and you create that file if it isn't there yet. You can write the rule yourself or ask Claude to suggest one. With the rule in place, run the eval again so that `/code-review` reviews the test set's past pull requests once more. The command is a public beta in Claude Code v2.1.346 or later and requires a Claude subscription.